**Surviving the loss of a cluster or host (MCP tunnels, Claude Enterprise)**

If an MCP tunnel has to go on answering requests while one of your clusters or hosts is down, it can't depend on that one location. Claude Enterprise handles this need by letting one tunnel run on more than one cluster or host. Every location carries a separate install of the tunnel stack, so a stop in one place leaves another in service. This setup is called running several installs of one tunnel.